**The 10-second limit for organization text above the message box**

Ten seconds is all the time that Claude Desktop on third-party (3P) allows for producing the organization's line above the message box. Once that limit passes, the app stops the program and also whatever the program launched. During those seconds the program works as the same user who is running Claude Desktop, shows no window, and receives no arguments. These launch rules apply to the status line program named in the `sessionStatusLine` key.